**Q: Setting up developer laptops to run Claude Code against Amazon Bedrock. Which Claude Code version should go in the onboarding notes?**

Write down the latest one. When Claude Code is used with Claude in Amazon Bedrock, the service that offers Claude through the Messages API on the `bedrock-mantle` endpoint, it should be on its newest version. Developers who already have Claude Code installed can upgrade with one command:

```bash
claude update
```

Put that command in the onboarding notes as a step before anyone starts working through Bedrock. Each developer also needs an AWS account with Amazon Bedrock model access enabled for the Claude models they intend to use.